**Signing in from an unverified email domain**

Claude for Government routes people to a tenant by the domain of their email address. When no active tenant has verified that domain, sign-in fails with the message "We couldn't find an organization for that email." The same message reaches every person while Anthropic is still completing the tenant's setup. An administrator who can get in should verify the missing domain in the **Domains** settings. When all administrators are unable to sign in, the agency's Anthropic representative is the one to contact.